A warehouse coordinator enters part codes in capital letters all day. She likes speaking her questions to Claude on her Mac, but since turning that on, Caps Lock starts dictation when she wanted capitals. The cause is the voice shortcut of quick entry in Claude Desktop, which takes over the Caps Lock key when enabled. She doesn't have to give up dictation to get the key back.

She opens Claude Desktop, goes to **Settings > Desktop app** (**Settings > System**, under **This computer**, in the older Settings layout), and clicks the dropdown next to **Voice shortcut**. It lets her enable Caps Lock for voice input, set a custom keyboard shortcut, or disable the shortcut entirely. A custom shortcut keeps dictation available on a different key combination. Voice dictation requires macOS 14 or later.